To give the Claude Cookbook's Python memory and context management notebook access to Claude's API, first get an Anthropic API key at https://console.anthropic.com/. Next, run `cp .env.example .env` in the directory that holds the notebook and put the key into the new file as `ANTHROPIC_API_KEY`. Once the setup cell runs, the values from `.env` are loaded as environment variables, and the call responsible is `load_dotenv()`, which `python-dotenv` provides:

```python
from dotenv import load_dotenv

# Load environment variables
load_dotenv()
```